Claude Fable 5.2 and Claude Mythos 5.2, when used as the executor model with Claude Platform's advisor tool (beta), accept exactly two advisors: Claude Fable 5.2 and Claude Mythos 5.2. The limit follows from the tool's rule that the advisor, the model giving advice, is at least as capable as the executor. Naming any other model as advisor gets a 400 `invalid_request_error`. Claude Fable 5.1 and Claude Mythos 5.1 are among the rejected models.